**My manager asked for a staged launch plan for Inference hooks. What levers do I have to phase in enforcement?**

You have three. Inference hooks, a Claude Enterprise feature, send governed requests to your organization's AI security server for an allow or deny verdict, and each control limits how soon those verdicts affect people:

- **Shadow mode** observes verdicts on live traffic but doesn't act on them.
- **A rollout percentage** inspects only the fraction of requests that you choose.
- **Exclusions** exempt certain members.

Exclusions are narrower than they sound. A member is exempt only when two conditions both hold: the member is set to **Custom roles**, and the member is assigned one of the roles you chose. Together these controls mean that nobody has to be blocked on the first day.